At a growing insurance software company, Noor tracks dozens of credentials, including those for the Claude API, in scattered notes and a spreadsheet. She can't say who has seen which one, and replacing them takes days.

A Key Management System (KMS) is meant for this stage, when an organization scales and its API keys and other secrets multiply. It is a centralized solution for storing, accessing and managing secret keys. All secrets, Claude API keys included, live in one secure, encrypted location. Fine-grained access controls determine who can view or use specific keys. Audit trails record every access and change for compliance and security purposes, which answers Noor's question about who saw what. Regular key rotation becomes easy. Many KMS solutions, though not necessarily all, also integrate with popular cloud platforms and development tools.